Pyvar Operational Risk is a plugin listed on the Claude marketplace at claude.com/marketplace/plugins/pyvar-operational-risk. According to its listing, it provides 44 functions for operational-risk work. The listing summarizes their coverage as "LDA, AMA, SMA, RCSA, KRI, scenario, BEICF, cyber/model/IT risk". LDA stands for loss distribution approach, "scenario" refers to scenario analysis, and the final item groups three risk areas: cyber risk, model risk and IT risk. An "Add to Claude" link appears on the plugin's marketplace page.